A sync job that mirrors an agent's memories into another database cannot wait for a push from Anthropic. In Claude Managed Agents, a single memory or memory version produces no webhook, just as an environment's self-hosted work items produce none, and the absence of a `memory_store.updated` type is by design. Even deleting a store, which cascades to its memories and versions, yields only one `memory_store.deleted` event. To detect per-memory changes, the job polls the memory-versions endpoints.